**Q: Some uploads on my platform only make sense when you consider the image and its text as a pair. Does that change which moderation approach I should pick?**

Yes, it points toward Claude. A need for multimodal support, meaning the handling of more than one media type, is a key indicator for choosing an LLM such as Claude over a traditional ML or rules-based moderation approach. Claude's multimodal capabilities allow it to analyze and interpret content across both text and images. That makes it a versatile tool for comprehensive moderation in environments where different media types need to be evaluated together, as with your paired uploads.